**What happens after `user.define_outcome` is sent**

`user.define_outcome`, sent with a rubric, puts a Claude Managed Agents session into a cycle of work and grading. The rubric is a set of explicit, independently gradeable criteria for the deliverable. The harness, which runs on Anthropic's side of the hosted service, grades the agent's work against those criteria and iterates until the rubric passes. This kickoff is the default for a job with one deliverable, and it is used instead of a `user.message` kickoff, never alongside one.